The Admin API for project tags is a beta part of the Claude Admin API, offered to eligible Claude Enterprise organizations. One of its endpoints is List Project Tag Values (`GET /v1/organizations/apps/project_tag_keys/{project_tag_key_id}/values`), which lists the values on a tag key's list. That endpoint has the same availability: it is in beta, and an organization that doesn't have access to project tags receives a `404` when calling it.